**Feeding Claude spend into an internal dashboard**

Every Monday, an engineer at a freight tracking company is asked how much its shipment-status assistant used and cost the previous week. Waiting for the Google Cloud bill is too slow, and management wants the numbers in the company's own dashboard.

Claude Models on Google Cloud (Anthropic managed), the Claude API run by Anthropic and reached through a Google Cloud project, offers two routes. For a quick look, the **Usage** and **Cost** pages in the Claude Console display the data. For the dashboard, the engineer can query the same kind of data with the Usage and Cost Analytics API, which is in beta.

Two setup details matter for the API route. Usage and cost endpoints use the base URL without the workspace, and of the three predefined IAM roles, only `roles/claude.admin` allows usage and cost calls.